**When a session's machine disappears**

After a retail company moved its runners onto cheaper spot capacity, cloud administrator Lucía saw sessions that were already under way asking for fresh runners. The `spawn-runner` hook, which the orchestrator runs for each spawn request in a Claude Code self-hosted environment (public beta on Team and Enterprise plans), logged `runner_lost` each time.

That is a value of `CLAUDE_RUNNER_SPAWN_REASON`, available with Claude Code v2.1.318 or later on the orchestrator. `runner_lost` means the runner that held the session stopped reporting to Anthropic, deregistered, or was deleted. The job is to find what stopped the runner or cut it off from Anthropic. Candidates include a node eviction, an out-of-memory kill, a spot reclaim, or the team's own rollout or scale-down. Lucía compares the request times with her provider's reclaim events and the deployment history, while the hook keeps starting a runner as usual.